**Claude Duet under Mobile app restriction**

Claude Duet's mobile apps get the same treatment as Claude for iOS and Claude for Android under the Mobile app restriction setting, which owners on Team and Enterprise plans use to limit work account use in Claude Mobile apps. Block unmanaged apps blocks them, and Block all mobile apps blocks them too. Dictation, read aloud, and new voice calls may still work in Claude Duet's mobile apps.